**One of our hosts has a drifting clock, and its Inference hooks verifier started refusing requests. Is the timestamp check supposed to do that?**

Yes, once the drift passes 5 minutes. In Inference hooks, which only Claude Enterprise organizations have, the `webhook-timestamp` header is the signing time as Unix seconds in a decimal string. Your AI security server must reject a value more than 5 minutes from its own clock, whether ahead or behind. A gap that large means either that the request was replayed or that the clocks disagree, and yours is the second case. Correct the host's clock and keep the check. In Python, with `timestamp` as the header value:

```python
TOLERANCE_SECONDS = 300

signed_at = int(timestamp)
if abs(time.time() - signed_at) > TOLERANCE_SECONDS:
    return False
```